What remains to try when empty Claude Messages API responses persist after the text blocks following tool results have been removed? Repeating the call as-is won't work, since Claude regards the turn as complete. In Python, detect the case with `response.stop_reason == "end_turn" and not response.content`, append `{"role": "user", "content": "Please continue"}` to `messages`, and call `client.messages.create` again. This technique is a continuation prompt, and it is meant as a final option. It must not be used while an async tool call is still running.